The `inline-tools-2026-09-15` beta of the Claude API provides append-only ways to change tools during a session. On models with preserved thinking, such as Claude Mythos 5.2 and Sonnet 5.5+, a thinking block's `signature` records the set of `tools`, so editing that set invalidates earlier reasoning. Two cases have no natural append-only form without the beta: changing a tool's definition under the same name, and a connector that re-lists its tools. A rename-and-withdraw workaround does exist, though it is rarely worth using. Check platform availability before relying on the beta.